Hard-coded in a notebook for a brewery's tasting-note generator is a dictionary of Claude prices that a former teammate typed from memory. The new developer wants to use it to estimate what caching and batching would save.

Sizing a cost lever on the Claude API starts with fetching two Anthropic pages, and this step is required before any estimate. One is the platform guide "Optimizing for cost and intelligence", which publishes measured results. The other is the Pricing page, always the place to get per-model prices, because remembered rates are never to be used. Per-model figures change with each model release, and the price of a cache read differs by model, so no single number covers all of them.

The cost-optimization report lists the pages fetched, with dates, among its opening assumptions.